Refactoring code, installing dependencies, running tests and creating a migration might each seem to call for a dedicated tool. An agent can do without them if Claude works out how to reach those results using generic tools like `bash`, `read`, `write`, `edit`, `glob` and `grep`. That approach lets one tool set cover a huge range of programming situations nobody designed for in advance, and it is the approach Claude Code takes.